Decode a SPIFFE workload's signed identity token, its JWT-SVID, and you can sort the claims that matter for Claude API federation by where they come from. The spec fixes the workload's SPIFFE ID as `sub`. The fetching caller names the audience, which lands in `aud`. The remaining pair depends on how the issuer is configured: Anthropic's Workload Identity Federation insists on them while the JWT-SVID spec leaves them unmandated. Those two are `iss` and `iat`, and the implementation must be set up to fill them in.